A newsletter publisher has an agent that writes one script to fetch articles, check links and then publish an issue. The developer wonders whether calls buried inside that script slip past her confirmation rules, and she considers splitting the script by hand to be safe.

She doesn't need to. In Claude Managed Agents with async tools (beta, header `managed-agents-2026-04-01`), the agent calls tools from scripts, and permission policies, the rules that decide which calls need your confirmation, apply to each call that a script makes. A call that needs confirmation doesn't start until you allow it. Only the code that needs that call's result has to wait, so link checks can proceed in the meantime, although the server can delay a call.

If publishing is a custom tool, one that her own application runs, she holds the call in her client until she allows it.